# `/claude-api preserved-thinking-migration`: setup and purpose

`/claude-api preserved-thinking-migration` helps find the place where your code makes the change that invalidates Claude's thinking blocks and causes the 400 "bound to a different conversation". Update Claude Code first:

```text
claude update
```

Then, in Claude Code inside your code's repository, run:

```text
/claude-api preserved-thinking-migration
```

Looking for the change by hand is the other option.